A work item, in the claude-quickstarts OpenShell demo for Claude Managed Agents, is the queue entry that a session gets each time it has something to run. The `ant` CLI stops a work item as soon as the poller's `--on-work` script returns. For that reason the demo's script, `on-work.sh`, waits for the worker to exit before returning, and one poller serves one session at a time.